Hermoso creator campaigns, as the Claude marketplace listing for the Hermoso Creators & Affiliates plugin describes them, are campaigns that pay creators for their posts. The listing names three payout models, meaning three ways of working out what a creator earns: a rate per 1,000 verified views, a payment per approved post, or payment from a pool.